**Memory stores in two Managed Agents quickstarts**

Two projects in Anthropic's claude-quickstarts repository use the memory stores of Claude Managed Agents, and they put them to different purposes. One keeps a store as a body of distilled knowledge to be queried many times. The other splits its stores by whether the agent may write to them.

Managed Agents: Knowledge Wiki is a deal-room knowledge wiki. It takes a corpus of documents and distills it once into a versioned wiki held in a memory store. The distillation is a single dynamic workflow run that extracts, resolves and consolidates. Analysts' repeated questions are then answered from the wiki. According to the repository's README, every fact in those answers carries provenance, and the cost per question is lower than with raw-document search. The worked example uses a real M&A data room fetched from public SEC EDGAR filings.

Managed Agents: Daily Brief, a scheduled agent that posts a short weekday brief to Slack, has two memory stores side by side. Preferences live in a read-only store, and state lives in a read-write store. The project's run steps are built for unattended operation and are designed to fail well, using three devices: per-source bookmarks, a ledger that prevents repeats, and a rule for read failures. Under that rule, a source that could not be read is reported as unreadable. It is not presented as a quiet day.

The Knowledge Wiki thus illustrates one distillation followed by many questions, while Daily Brief illustrates a recurring run with separate stores for preferences and state.